An audio engineer receives a headerless sound file from a colleague's Zoom meeting bot and asks three practical questions: how are the samples stored, how many per second, and how many channels?

The flag table in the zoom-meeting-sdk-windows skill, part of the partner-built Zoom plugin for Claude, answers each one for raw PCM audio from the Zoom Meeting SDK for Windows. `-f s16le` means signed 16-bit little-endian PCM. `-ar 32000` sets the sample rate, and the skill notes that Zoom uses 32kHz. `-ac 1` means mono, while `-ac 2` is the value for stereo. The same flags serve ffplay and ffmpeg, as in the skill's conversion to WAV:

```cmd
ffmpeg -f s16le -ar 32000 -ac 1 -i audio.pcm output.wav
```

Raw PCM files have no headers, which is why the format is stated on the command line.